Go SDK 2.0.0 is Anthropic's first Go release to send requests with Claude API version `2026-10-21`, and its module path is `github.com/anthropics/anthropic-sdk-go/v2`. Upgrading has two parts. First, every import of `github.com/anthropics/anthropic-sdk-go` and of its packages, such as `github.com/anthropics/anthropic-sdk-go/option`, is changed to begin with `github.com/anthropics/anthropic-sdk-go/v2`, because a new major version of a Go module has a new import path. Then the module is fetched:

```bash
go get github.com/anthropics/anthropic-sdk-go/v2
```